**Using your organization's gateway in the Claude desktop app**

Suppose your company runs an LLM gateway (a proxy in front of the model provider) but hasn't deployed gateway settings to the Claude desktop app. You can supply the base URL, the credential and the other fields by hand. The entry point is **Configure Third-Party Inference** in the **Developer** menu. To get that menu, choose **Help > Troubleshooting > Enable Developer Mode**, and expect the app to restart. What you enter there is the third-party inference configuration, which the desktop app consults for gateway routing.